`response.stop_reason == "refusal"` is the test that Anthropic Python SDK code uses to spot a request declined by a safety classifier. The true branch reads `stop_details`, takes its `explanation` if the object exists, and prints a default sentence otherwise. Content blocks are read only under `else`.

```python
client = anthropic.Anthropic()

response = client.messages.create(
    model="claude-opus-5-6",
    max_tokens=1024,
    messages=[
        {
            "role": "user",
            "content": "How do I prevent buffer overflows in C?",
        }
    ],
)

if response.stop_reason == "refusal":
    details = response.stop_details
    explanation = details.explanation if details else None
    print(explanation or "This request was declined.")
else:
    for block in response.content:
        if block.type == "text":
            print(block.text)
```